**A summary written without earlier reasoning**

An agent on Claude Mythos 5.1 supplies its own summarization prompt, and its developer wonders what the summary can draw on and who writes it. The author is Claude Mythos 5.1 itself, being the model the request names. Earlier thinking is not part of what gets summarized, since a custom prompt was passed in `instructions` and this is a model with preserved thinking. Both behaviors belong to the Claude API's threshold compaction; the on-demand form differs, as its summarizer always reads earlier thinking.